How much extra does it cost to store a board game's rulebook so a rules-question bot doesn't reprocess it, and how long does the stored copy last? A hobby developer using Claude Opus 4.8 on the Claude API needs both answers.

Prompt caching offers two kinds of write. A 5-minute cache write costs 1.25x the model's base input price, and a 1-hour cache write costs 2x. A cache read (hit), billed when a later request retrieves the content, costs 0.025x to 0.1x of base input depending on the model, and has the same duration as the write before it.

Claude Opus 4.8 has a base input price of $5 per million tokens. Storing the rulebook costs $6.25 per million tokens for 5 minutes or $10 for 1 hour, and each read costs $0.50, which is 0.1x.